# Decision guide: can your organization call Claude Opus 5.6?

Claude Opus 5.6 is a Covered Model. It requires 30-day data retention, with an exception for organizations that are eligible to use it with zero data retention (ZDR). On the Claude API, a request that falls short of this requirement gets a 400 error. The next step depends on the organization's existing arrangement.

| Arrangement | What to do |
| --- | --- |
| Standard data retention | No change is needed. |
| Enterprise Frontier Safeguards ZDR | Use Claude Opus 5.6 under that arrangement. |
| Legacy ZDR | Check eligibility before moving traffic. |

Legacy ZDR is the name for any ZDR arrangement other than Enterprise Frontier Safeguards ZDR. It is the one case with an uncertain answer. Some organizations cannot use Claude Opus 5.6 under it, and others have to get approval or accept terms first.

**When Legacy ZDR does not cover the model.** The organization can enable 30-day retention for a workspace and send its Claude Opus 5.6 calls from that workspace. Retention set this way affects the entire workspace. Any workload that needs Legacy ZDR belongs in a different workspace, running on a model that has no retention requirement.

**When traffic runs through a cloud platform.** The requirement still applies, and retention might have to be turned on there. On Amazon Bedrock, retention that the account enabled earlier for a different model can extend to Claude Opus 5.6.